For two days, a Claude Fable 5 agent has been rewriting the invoice export of a bookkeeping product. The harness ends each stage with "now critique what you just wrote," in the same conversation that produced the code. The developer wonders whether there is a stronger check.

There is. For long runs on Claude Fable 5, separate verifier subagents with a fresh context tend to outperform self-critique. A verifier subagent is a second agent, started without the builder's working history, whose job is to check the work against the specification. The advantage is a tendency and does not guarantee that every defect is caught.

The developer replaces the critique step with an explicit instruction, filling in the interval:

```text
Establish a method for checking your own work at an interval of [X] as you build. Run this every [X interval], verifying your work with subagents against the specification.
```